**Making an eval hold up months later**

*Asked:* We'd like to rerun our Claude API eval next quarter and trust the comparison with today's scores. I figured committing the test cases to git was all it takes. Anything missing?

*Answered:* The cases are only part of it. Reproducibility over time needs three things: pinned dependencies, a specified environment, and the case set versioned together with the grader (the function that turns an output into a score).

The grader matters because scores from before and after a grader change are not comparable. If someone edits the scoring logic between now and next quarter, the new numbers can't be set against today's. Versioning cases and grader as a pair shows you which runs share the same scoring.